Before removing an advisor model from a Claude Managed Agents (beta) agent, check which type its `multiagent` block has. Sending `{"type": "multiagent_20261001", "advisor": {"type": "disabled"}}` to an agent on the older type switches types, which swaps out the entire block: the `agents` list disappears, and both `subagents` and `workflows` end up on by default. The safe route for that older type, `coordinator`, is to send the block again under the same type with the advisor entry deleted from `agents`, or to send `"multiagent": null` if nothing else was listed.